# Code review: a log-archiving `post-session` hook

This Bash script is a `post-session` lifecycle hook for a Claude Code self-hosted runner (public beta, Team and Enterprise plans). The runner executes it after the Claude Code process exits.

```bash
#!/usr/bin/env bash
set -u
echo "client: $CLAUDE_RUNNER_CLIENT_PLATFORM"
case "$CLAUDE_RUNNER_EXIT_REASON" in
  completed) ;;
  failed|abandoned)
    cp "$CLAUDE_RUNNER_DEBUG_LOG_PATH" "/var/archive/$CLAUDE_RUNNER_SESSION_UUID.log" ;;
esac
for ws in $CLAUDE_RUNNER_WORKSPACE_PATHS; do
  your-verify-step "$ws" || exit 1   # intended to fail the session
done
```

**Platform line.** `CLAUDE_RUNNER_CLIENT_PLATFORM` (Claude Code v2.1.229 or later) holds values such as `web_claude_ai`, `desktop_app`, or `ios`, but it is unset when the session has no recorded or recognized surface. Under `set -u`, write `"${CLAUDE_RUNNER_CLIENT_PLATFORM:-}"`.

**The `case` block.** The variable has four values, and `interrupted`, meaning the session was stopped or taken off this runner, is missing. `abandoned` is reserved for a session another runner claimed, and the hook doesn't currently fire then. `failed` covers a crash or a setup failure after the process started. `completed` covers a normal exit, or the process exiting by itself after an archive or delete.

**The copy.** This works, since the debug log is still on disk while the hook runs. `CLAUDE_RUNNER_SESSION_UUID` is the canonical UUID form, and `CLAUDE_RUNNER_SESSION_ID` is the tagged `session_...` form.

**The loop.** The absolute paths are colon-separated, so set `IFS=':'` first. The value is empty for zero-repo sessions.

**`exit 1`.** It won't fail the session, because a hook failure is logged and ignored. Keep the work within `--post-session-hook-timeout-sec`, 60 seconds by default, which applies at every session end, runner shutdown included.

The hook also receives `CLAUDE_RUNNER_API_BASE_URL` for session-scoped calls and, from v2.1.280, the runner's fixed git settings in `GIT_CONFIG_COUNT`, `GIT_CONFIG_KEY_n`, and `GIT_CONFIG_VALUE_n`.